**Q: We keep guideline files all over our repo, and I'm curious. How does `/code-review` get its bearings before it starts hunting for problems?**

The `/code-review` command of the code-review plugin in anthropics/claude-plugins-official runs two preparation steps after deciding that a review is needed. First, a haiku agent returns a list of the relevant CLAUDE.md files, the repository's guideline files. It returns file paths only, not the files' contents. The list includes the root CLAUDE.md, if one exists, and any CLAUDE.md in a directory that contains files modified by the pull request. Second, a sonnet agent views the pull request and returns a summary of the changes. The parallel review agents are launched only after these two steps.